From cheapest to most expensive per million tokens, the rates run $0.50, $5, $6.25, $10 and $25. They correspond to a prompt cache read, ordinary input, a 5-minute cache write, a 1-hour cache write, and output on Claude Opus 5 (`claude-opus-5`), Anthropic's legacy Opus model. Output costs five times as much as input. Halving the input and output figures gives $2.50 and $12.50, which is what the Batch API's 50% discount produces.